**Timeline: The Release of Claude Whiteboards**

Claude Whiteboards lets a team brainstorm with Claude on a single shared board. Anthropic's Claude changelog records three points in its release.

**November: beta.** Claude Whiteboards entered beta in November.

**General availability.** Anthropic's changelog then announced that the feature was out of beta and generally available. At that point the company described it as rolling out to the Free, Pro, Max, Ultra, Team, and Enterprise plans. The rollout carried one sharing limit, which is that Free plan boards can't be shared by link or invite. The same announcement said the feature is on by default on Team plans, and it pointed new users to the Help Center.

**January 6: the Enterprise default.** In the announcement, Anthropic named January 6 as the day Claude Whiteboards would turn on by default on Enterprise plans. This step was limited in scope. It was to apply to eligible organizations, and among them to the ones that had not chosen a setting for the feature.

Read in order, the sequence runs from a November beta, to a general release across six plans with Team plans enabled by default, to a scheduled default for eligible Enterprise organizations that had not made a choice.